A spreadsheet kept by the maker of a meeting-minutes app for Mac maps Claude model IDs to the options each model accepts. She updates it by hand, and a recently announced model has no matching name in her Swift project.

Claude for Foundation Models, the beta Swift package for Apple's Foundation Models framework on the OS 27 betas, already holds that information. Its `ClaudeModel` constants follow the API model IDs, so `.opus5` stands for `claude-opus-5`. Every constant also carries its model's capabilities: sampling parameters, effort levels, adaptive thinking, structured output, and image input.

New models arrive as new constants in releases of the package, so the missing name depends on the package release she has installed. To see what is currently available, she inspects `ClaudeModel` in Xcode. An ID that isn't compiled in can still be used by constructing a `ClaudeModel` with explicit capabilities.